# Questions and answers: folders in a Claude Desktop on 3P export and import

Claude Desktop on third-party (3P) lets users export a zip file when `exportEnabled` and `enabled` are on under `claudeAiImport`. The import answers assume that the user confirmed the file is their own.

**Which folder's files are exported for a project?**
The export takes the project's folder directly inside the **Projects** folder of the user's Claude files folder, `~/Claude/Projects` by default.

**What if a project has several folders in that location?**
Only the first one is exported. Files that the user added under **Files** are included as well, along with the folders there that **Merge into existing** added.

**Are project folders inside an allowed folder covered?**
In Claude Desktop 20.24353.0 or later, the export covers project folders in a `Claude/Projects` folder that the app created inside an allowed folder.

**What happens to other folders that a project uses?**
The file records their paths, and also the paths of folders and files that scheduled tasks use. If `allowedOrganizationUuids` is set, the file is limited to sessions, their files, and project names and instructions.

**Where do project files land on the new device?**
Each project gets a new folder with a copy of its files. The project's instructions reach Claude once the user accepts them.

**Does the import reconnect folders?**
It connects none, either to a project or to a task.

**Do all Code sessions transfer?**
A Code session or Code scheduled task is imported only when the new device trusts its folder. Sessions started without choosing a folder are normally left out, because the new device normally doesn't trust their private folders.